Picture a Claude API integration that streams its responses, sends beta headers, and includes a trigger config for an advanced feature that runs only on supported models. Those pieces together describe Compaction. A reviewer of such code should keep in mind that more than one way of triggering Compaction exists, and should confirm that the model in use is among the supported ones.